**Troubleshooting: new features are missing from Claude for Android**

*Symptom.* The latest Claude features are not visible in Claude for Android, Anthropic's mobile app for Android devices.

*What to consider.* The app on the device may need a manual update, meaning one that the user starts by hand. This is a possibility and not a certainty: absent features are a reason to try updating, but they do not prove that the installed app is out of date.

*Where the fix happens.* The update is carried out in the Google Play Store app. The procedure that the Claude Help Center gives for it is taken from Google's own instructions, so every menu name below is a Play Store label and not a setting inside Claude.

*Fix.* Work through these five steps in order:

1. Open the Google Play Store app.
2. Tap the profile icon at the top right.
3. Tap "Manage apps & device."
4. Under Updates available, tap "See details."
5. Tap "Update" next to Claude for Android.

*Scope.* These steps apply to Claude for Android, and they rely on the Google Play Store app from the first tap to the last. The fifth step is the one that updates the app, while the four before it only lead to the place where the "Update" button for Claude appears.